**I've worked on plenty of corporate-backed nonprofit programs, and there's usually more than one outside partner. Is Anthropic running Claude Corps with anyone besides CodePath, and how does it explain its interest?**

There is a second partner: Anthropic is working with both CodePath and Social Finance to run Claude Corps. CodePath has a specific stated role as employer of record for the fellows, the AI-trained, early-career people placed in nonprofits for 12 months. As for motive, Anthropic describes Claude Corps as fitting into its broader commitment to extend AI's benefits beyond the tech sector. Its on-demand webinar, "Claude Corps: How to Become a Host Organization," lists among its topics why Anthropic is doing this and why it is partnering with CodePath and Social Finance.